**How the product-legal cold-start interview begins**

The product-legal plugin in Anthropic's GitHub repository anthropics/claude-for-legal is configured through a skill called cold-start-interview, a scripted setup conversation that Claude conducts with the user. Its opening rests on a claim about the practice itself. Product counsel, the skill says, is "the practice where legal is closest to the company," and it changes the most from place to place. For that reason the plugin announces that it has to learn what "risky" means at this particular company before it can say whether anything is risky.

The learning comes from questions and from documents. Claude is told to ask about the company, its review process and what the user has blocked in the past. It then asks to read ten of the user's past launch reviews. The skill is specific that it wants the reviews and not the PRDs (product requirements documents), because the reviews are where the company's risk calibration lives.

Before any product-legal specifics, the interview runs Part 0, made up of two quick questions: who is using the plugin, and what is connected. According to the skill, the answers shape how the plugin works, not what it can do.

The first question offers three roles:

1. Lawyer or legal professional: an attorney, a paralegal, or product-legal ops working under attorney oversight.
2. Non-lawyer with attorney access: a PM, founder, business lead or marketing ops person who has an in-house or outside attorney to consult.
3. Non-lawyer without regular attorney access: someone handling the matter on their own.